Drone photographers check flying conditions through a chat app, and its developer is writing the code that reads Claude's function requests. The app's `get_weather` tool requires a `location`. He types only "What's the weather?" and might get back this block from the Claude API:

```json
{
  "type": "tool_use",
  "id": "toolu_01A09q90qw90lq917835lq9",
  "name": "get_weather",
  "input": { "location": "New York, NY", "unit": "fahrenheit" }
}
```

This is a `tool_use` block, Claude's structured request for the application to run a tool. It has four fields: `type`, an `id`, the tool's `name`, and an `input` object with the arguments. The `id` goes back as `tool_use_id` in the `tool_result`.

The `input` deserves attention, because the user mentioned neither New York nor Fahrenheit. Claude, particularly Claude Sonnet (the family that includes Claude Sonnet 5.6), might guess values nobody supplied. The behavior is not guaranteed, so his code can't treat every argument as user-stated.